Staging should always use the newest packages, and production should stay on the ones that were tested. That is the rule a bakery chain's developer wants for an ordering assistant built on Claude with Anthropic's spreadsheet package and the chain's own recipe-scaling package.

The optional `version` field on each Agent Skill entry handles this. Agent Skills are folders of instructions, scripts, and resources listed under `container.skills` in a Messages API request that also includes the code execution tool. The value `latest` is accepted for both Anthropic and custom Skills, which suits staging. Pinning uses a different format per source: Anthropic Skills take a date like `20251013`, and custom Skills take a version ID like `skver_01AbCdEfGhIjKlMnOpQrStUv`. In Python, with example values:

```python
production_skills = [
    {"type": "anthropic", "skill_id": "xlsx", "version": "20251013"},
    {
        "type": "custom",
        "skill_id": "skill_01AbCdEfGhIjKlMnOpQrStUv",
        "version": "skver_01AbCdEfGhIjKlMnOpQrStUv",
    },
]
```

Staging sets both `version` values to `"latest"`.